**We have dozens of internal functions. My plan is to register every one as a tool on every Claude API request, since more options should make the agent more capable. Any downside?**

There is one: an oversized tool list can confuse the model. Tools in the Claude API are functions you define with a name, description and input schema, and the recommended practice is to limit their number and keep the set focused.

Start from the job the request has to do and include the tools that serve it. An assistant that looks up records and emails the results needs `search_database` and `send_email`, and it can do without `get_weather`. For the tools you keep, use specific names and detailed descriptions that state when each one should be called.